`waits for an open run` in the log of a self-hosted Claude Managed Agents server is associated with a risk detection check that never finishes. When the server crashes during a check, that check blocks new ones, and the log can show this text for as long as the block lasts. The check clears 20 hours after its start time. Turning risk detection off and then on again doesn't clear it, so the remedy is to wait.